**Architecture decision record: sourcing agent skills from an open-source project's repository**

**Context.** Our documentation agent runs on Claude Managed Agents (beta, header `managed-agents-2026-04-01`) with `claude-opus-5-6`. We want its skills, the `SKILL.md` instruction directories that teach it our workflows, to live in the project's public GitHub repository. The project merges pull requests from people outside the team.

**Forces.** Skills under `.claude/skills` in a mounted repository are agent instructions, and the platform loads them at session start without a review step. That places the repository inside the agent's trust boundary. A skill can be added or altered by anyone able to commit: a contributor, an external pull request that gets merged, or a compromised dependency. Session tools such as `bash` and `web_fetch` let those instructions act, not merely advise.

Discovered skills follow the checked-out state. A `github_repository` resource that sets `checkout` (`Checkout` in C# and Go) gets the skills of that branch or commit. A resource without it gets the default branch, which in this project changes with every merge.

Sandbox type is also constrained. Repository skill discovery runs in cloud sandboxes, and self-hosted sandboxes don't support GitHub repository resources.

**Decision.**

1. Sessions that need these skills run in cloud sandboxes.
2. A maintainer reads everything in `.claude/skills` before the repository is mounted.
3. The resource's `checkout` names the commit that the maintainer read.
4. Forks and repositories the team doesn't trust are never mounted.

**Consequences.** Skill changes reach the agent only after someone reviews a newer commit and updates `checkout`. Work that has to stay in a self-hosted sandbox can't use the GitHub route for its skills.